**Fixing `The current directory no longer exists` in Claude Code**

This Claude Code startup error clears once you run `claude` from a directory that exists. Change to your home directory, your project directory or another existing folder, then launch again.

One case needs an extra step. If the directory was deleted and then recreated at the same path, your shell still holds the deleted one. Re-enter it first:

```bash
cd "$PWD"
claude
```

Leaving the directory and coming back works too.